**Will calling reveal_token twice give me a different token?**

*Lost the value I fetched yesterday. If I hit the reveal endpoint again, do I get a new one?*

You get the same one, unless the token has been rotated in between. In the Claude API's Tunnels API, repeated calls to `POST /v1/tunnels/{tunnel_id}/reveal_token` return the same connector token, the credential used to run the tunnel, until that token is rotated. After a rotation the value differs, and the `id` field in the response changes too. Send the `anthropic-beta: mcp-tunnels-2026-06-22` header each time, because the Tunnels API is in research preview, and note that it may change without a deprecation period.